A museum is cataloguing hundreds of scanned letters with an agent that spreads the job over many workers. Midway through, the developer's housekeeping code tries to put away workers that look idle, and finds that it cannot.

The agent uses dynamic workflows in Claude Managed Agents (beta), a feature that lets an agent start a workflow run for work with many pieces. The run has threads, each an isolated event stream for one agent. Ordinarily a session thread can be archived once it is idle, and a thread parked on a pending tool call (`requires_action`) qualifies. Workflow run threads are the exception: for as long as the run stays open, its threads cannot be archived, idle or not.

The housekeeping code should leave those threads alone while the run is open.